To save time, the founder of a museum audio-guide company made all seven colleagues administrators of its Claude Console organization. Now the bookkeeper can add and remove people, which nobody intended.

Organization roles fix this. A Claude Console organization has five, and every one includes the Playground:

| Role | Adds to the Playground |
| --- | --- |
| `user` | Nothing further |
| `claude_code_user` | Claude Code |
| `developer` | Managing API keys |
| `billing` | Managing billing |
| `admin` | All of the above, plus managing users |

The bookkeeper fits `billing`. Scriptwriters who only try out prompts fit `user`. The engineer who issues keys for the mobile app needs `developer`, and the one who works in Claude Code needs `claude_code_user`. Only `admin` can manage users, so the founder keeps it. Claude Enterprise organizations have a different set of roles.